Keeping a team's Claude Code sessions on its own Amazon Bedrock billing means limiting members to the team-specific model ids defined under `models`. Claude apps gateway checks the `availableModels` allowlist on each request it handles. Membership comes from identity provider (IdP) groups, so write one policy per group, end with a catch-all for developers who match none, and place them under `managed.policies` in `gateway.yaml`:

```yaml
managed:
  policies:
    - match: {groups: [team-platform]}
      cli: {availableModels: [platform-claude-opus-4-8], enforceAvailableModels: true}
    - match: {groups: [team-data]}
      cli: {availableModels: [data-claude-opus-4-8], enforceAvailableModels: true}
    - match: {}
      cli: {availableModels: [claude-opus-4-8, claude-sonnet-4-6], enforceAvailableModels: true}
```